A developer on Claude Platform who needs a new workspace, for example to keep a production environment apart from other work, has to ask an organization admin, as nobody else can create it. Getting into the workspace also takes an admin's action: people with the organization developer or organization user role must be added by an admin before they have access.